**Decision guide: what `/design-handoff` does with what you give it**

The `design-handoff` skill in the design plugin of Anthropic's anthropics/knowledge-work-plugins repository produces developer handoff specs. What it instructs Claude to do depends on the input and on which connectors, the links to outside tools, are available.

**If you pass a Figma URL** after `/design-handoff`, Claude is told to pull the design from Figma. The skill's tips recommend sharing the link, since it allows exact measurements, tokens and component info to be pulled.

**If you pass no URL**, Claude is told to work from your design description or screenshot. In either case two more tips apply: mention edge cases, as in "What happens with 100 items?", to help with boundary conditions, and state the tech stack, as in "We use React + Tailwind", to get relevant implementation notes.

**If a design tool is connected**, the instructions are to pull exact measurements, tokens and component specs from Figma, export assets, and generate a complete spec sheet.

**If a project tracker is connected**, the instructions are to link the handoff to the implementation ticket and create sub-tasks for each section of the spec.

Those sections come from the skill's Markdown "Handoff Spec" template:

- Overview
- Layout
- Design Tokens Used (token, value, usage)
- Components (component, variant, props, notes)
- States and Interactions (element, state, behavior)
- Responsive Behavior
- Edge Cases
- Animation / Motion (element, trigger, animation, duration, easing)
- Accessibility Notes